Channels is a Claude Code feature that forwards Telegram, Discord, or iMessage into a session, so that Claude reacts to messages while you're away. It is separate from Remote Control, which connects claude.ai/code or the Claude app for iOS and Android to a Claude Code session running on your machine so you can continue that session from another device.